**Log strings to watch for during a zero-gap Compose cutover? Claude Enterprise MCP tunnel.**

There are three gates, in order, all in the logs of the new (second) Compose project, and all before the first project is stopped:

1. After the new proxy starts, the `mcp-proxy` log must show `mcp-proxy listening`.
2. After the new tunnel client starts, the `tunnel-client` log must show `relay authenticated` and must have no `at capacity` line.
3. While you make tool calls from Claude, the `mcp-proxy` log must show `request completed` with status `200` or `202`, and no call may fail.

A miss at any gate means you leave the first project running, take the new one down with `docker compose -p "${NEW:?}" down` (`NEW` holds its name), and undo or correct the edit right away.